Setting up a fresh laptop for a new hire, an IT technician is told that the machine must be able to evaluate the team's AI security reviewer on pull requests. She needs a list of what to install. The program in question is the SAST (Static Application Security Testing) Evaluation Tool in the GitHub repository anthropics/claude-code-security-review, and it has three software requirements. Python must be version 3.9 or later. Git must be version 2.20 or later, for worktree support, since the tool creates a git worktree for each PR it evaluates. The GitHub CLI, whose command is `gh`, is needed for API access. A machine with an older Git or without `gh` does not meet the stated requirements, so she checks both alongside the Python version.